**Finding and removing the chats that hold a classic project in place**

Attached chats make the Claude Compliance API answer a classic project's delete with 409, so a cleanup script has to locate them first. Filtering by project alone does not work; the query needs one or more users too, whose IDs come from List organization users.

```text
GET /v1/compliance/apps/chats?user_ids[]={user_id}&project_ids[]={project_id}
```

For every chat returned, the script calls `DELETE /v1/compliance/apps/chats/{claude_chat_id}`. When all are gone, it repeats `DELETE /v1/compliance/apps/projects/{project_id}`. A classic project is one whose `is_coordinated` value is `false`.